**Q: I SSH into our cluster from WSL on my Windows laptop every day, so my key is obviously set up. Won't the Claude desktop app just pick it up when I add the machine to Claude Science?**

It won't. When you connect a machine to Claude Science over SSH on Windows, the Claude desktop app does not use the SSH keys or the SSH config stored inside WSL (Windows Subsystem for Linux). A key that works from your WSL terminal is therefore not used by the app while it stays there.

Copy the key into the `.ssh` folder in your Windows user folder. Then open **Science** in the app's sidebar, select **Add compute** under **Remote compute**, and pick the machine or select **Add SSH connection**. Connecting over SSH needs app version 18.57950 or later.